Lena teaches herself programming in the evenings and often stalls halfway through written tutorials. She understands what the code does but wishes she could ask the person who wrote it why a step is there.

Cooking with Claude, a series of live sessions from Anthropic, offers that contact. The series is built on Claude Cookbook, a free, open library of practical guides and runnable examples for building with Claude. In the live sessions, the authors of a build walk viewers through it and answer questions in real time, so the people responding are those who wrote the build. One session in the series is "Cooking with Claude: Building an SRE Incident Response Agent", where Gagan Bhat from Anthropic's Applied AI team builds an incident response agent with Claude Managed Agents. That session is available on demand.